Hookify is a plugin kept in the `plugins` folder of Anthropic's GitHub repository anthropics/claude-plugins-official, the folder for plugins that Anthropic develops and maintains itself. The plugin creates custom hooks whose job is to prevent unwanted behaviors. It has two ways of arriving at a hook. It can analyze conversation patterns to find the behaviors on its own, or it can work from explicit instructions in which the user states what should be prevented.